**For Key Vault, do I give cma-server a region like on AWS?**

No, the Azure block points at the key vault by its URL. In the settings file of a self-hosted Claude Managed Agents server, set `type` to `azure_key_vault`, then add `vault_url` and `prefix`:

```yaml
secret_store:
  type: azure_key_vault
  vault_url: https://my-vault.vault.azure.net
  prefix: cma-server-prod--
```

New vault credential secrets then go to that Azure Key Vault under names that begin with the prefix, and the server's database keeps only references. Use a key vault dedicated to the deployment, because an Azure role covers a whole key vault and not a prefix. Run `cma-server validate-store` against it before you rely on it.